Suppose a team has its own MCP server and wants Claude to call it through the tunnel it built with the quickstart for MCP tunnels, a Claude Platform feature in research preview. The server can join in either of two ways: as an entry in `docker-compose.yaml`, or by running on the same Docker network. It then gets a route in the proxy config, `config/mcp-proxy.yaml`. The swap finishes with a restart of the proxy service:

```bash
docker compose restart mcp-proxy
```